At a craft brewery, the one developer who connected Claude to the private batch-tracking service is handing it to an operations colleague and needs a list of ongoing chores.

The connection is an MCP tunnel on Claude Platform (research preview), which links a workspace to private Model Context Protocol (MCP) servers through a proxy, the routing component in the brewery's network. Under its shared responsibility model, the customer organization owns:

- All content and traffic crossing the tunnel, plus compliance with applicable third-party acceptable-use policies, Cloudflare's included.
- Following the deployment guidance.
- Keeping tunnel tokens and TLS private keys secure.
- Managing the server certificate and renewing it ahead of expiry.
- Setting up OAuth on every MCP server.
- Limiting network access for the proxy and the MCP servers.
- Telling Anthropic when a breach is suspected.

Those seven items become the handover checklist.